A community moderator sorting a week of posts on the Claude Cookbooks tracker sees a dead link report, a string of nonsense characters, an idea for a new notebook and a link to someone's side project. Each seems to need different handling.

The review-issue command in anthropics/claude-cookbooks (`.claude/commands/review-issue.md`) has Claude classify each issue, based on its content, as one of six types:

- **Spam/Noise**: gibberish, test posts, off-topic content or malicious intent.
- **Bug Report**: broken code, links or incorrect information in cookbooks.
- **Cookbook Proposal**: new content or significant additions.
- **Question**: usage, API behavior or a request for clarification.
- **Community Resource**: an external project or resource, redirected to Discord.
- **Duplicate**: already exists or has been addressed.

The type matters because the command's response guidelines differ by type. Her four posts fit Bug Report, Spam/Noise, Cookbook Proposal and Community Resource.